# Code review: a Claude Code hooks module that breaks static analysis rules

This JavaScript file was submitted as the hooks module of a Claude Code mod, the entry file whose functions Claude Code (v2.1.287 or later) calls when events happen. Claude Code analyzes the file statically at load time, and `claude plugin validate` runs the same analysis.

```javascript
export function register(on) {
  for (const name of ['session.start', 'tool.call']) {
    on(name, async ($, e, next) => {
      const { label } = await import('./label.js')
      const ui = $.ui
      ui.invalidate('ui.render')
      return next(e)
    })
  }
}
```

**The loop.** Each `on` call needs its event name as a string literal. A variable, or a loop over names, fails with `the event name passed to on() is not a string literal`. While unrolling the loop, avoid naming another variable or parameter `on` inside `register`, which fails with `"on" is declared again (shadowed)`.

**The dynamic import.** It fails with `a dynamic import(); a hooks module imports its own files with an import declaration`. Move it to the top as `import { label } from './label.js'`, or delete it, since `label` is unused. Switching to `require` is no fix, because every file must be an ES module. The path itself is acceptable: imports must be relative and stay inside the plugin directory, and `claude-code` is the only bare import allowed.

**The alias.** `const ui = $.ui` fails with `$.ui is used as a value`. Calls to `$`, the mods API, are written in full: `$`, namespace, method. Destructuring and computed indexing are ruled out too.

The revised module:

```javascript
export function register(on) {
  on('session.start', async ($, e, next) => {
    $.ui.invalidate('ui.render')
    return next(e)
  })
  on('tool.call', async ($, e, next) => {
    $.ui.invalidate('ui.render')
    return next(e)
  })
}
```